A skincare brand's founder advertises in many places: search, social feeds, two retail marketplaces and a chat assistant. Each has its own dashboard, and she wants to know whether one tool could cover all of them along with her website data.

According to Adspirer's listing in the Claude marketplace, the Adspirer Marketing Analytics plugin reports across eight ad platforms: Google, Meta, TikTok, LinkedIn, Amazon, Microsoft, ChatGPT and Walmart Ads. For these it reports spend, clicks, conversions, CPA (cost per acquisition) and ROAS (return on ad spend), with a blended cross-channel view that puts the channels together. On the website side it also covers Google Analytics 4, Search Console and Tag Manager. Her Amazon, Walmart and ChatGPT ads are therefore in scope, and all of the reporting is read-only.